**Q: Will running a query through the DrugBank connector in Claude change any data? And which tools are involved?**

Querying does not change data, because it is read-only in the DrugBank connector for Claude. Four tools cover it:

- `list_drugbank_skills` and `get_drugbank_skill` load usage guides.
- `explore_schema` returns the data schema.
- `run_query` returns structured results.

Writing is a separate matter. The connector can write to your own DrugBank projects when you ask it to, and your organization's administrators can limit which actions are allowed.